**Revoking a capability when an app changes mode**

A user moves an assistant from an editing mode to a viewing mode, and the app wants Claude to lose its write tool from then on. The application makes that decision and must announce it, so the fitting feature is mid-conversation tool changes, a beta designed for control. The same holds when a new resource comes online. A different need, where a large library exists and Claude should find the relevant tools without being told, calls for discovery, which tool search provides.